**Stopping Claude Code from updating itself in the background**

If you'd rather Claude Code not download and install updates on its own, add an environment variable to `settings.json` under `env`. The entry is `{"env": {"DISABLE_AUTOUPDATER": "1"}}`. Native and npm installations let you confirm the result through `claude doctor`. An `Auto-updates` line reading `enabled` means the change hasn't taken effect, while `disabled (set by env: DISABLE_AUTOUPDATER)` means background updates are off.